**When the application keeps rewriting the conversation**

Application code that alters earlier messages, swaps the tool list or rewrites the system prompt between turns invalidates thinking blocks that were already produced on models like Claude Sonnet 5.6 or Claude Mythos 5.2. Removing the blocks gets a rejected Claude API request through, and so does `thinking.block_binding.prefix_mismatch_behavior: "drop_block"` (beta `thinking-binding-controls-2026-08-01`). Neither step changes that code, called the harness. Making the harness leave history unedited is what removes the cause of the "bound to a different conversation" 400 from the history-editing check.